**Q: What's the sequence for joining a Zoom meeting in the browser and getting its events?**

The Zoom plugin in anthropics/knowledge-work-plugins describes a user-initiated runtime flow of three steps for its REST API + Meeting SDK pattern (Pattern 3 of its guide "Retrieve Meeting Details and Subscribe to Events").

1. Call `GET /meetings/{meetingId}` to get the meeting number and password, and generate an SDK signature, which is a JSON Web Token (JWT).
2. Call `ZoomMtg.init()` and then `join()`, so that the user joins the meeting in the browser. `ZoomMtg` is the Meeting SDK object.
3. Register handlers with `ZoomMtg.inMeetingServiceListener()` for events such as `onUserJoin` and `onUserLeave`.

The handlers from step 3 receive events only for that specific meeting.